Exploring an idea visually, and in a non-linear order, calls for a different interface from a traditional chatbot or AI assistant. One product designed for that kind of exploration gives users a canvas-like environment in which they think next to an AI collaborator. That product is Cove, a visual workspace whose AI runs on more than one Claude model.